A recipe app runs on Claude Haiku 4.5. Its developer wants Claude to script many ingredient price lookups at once, and since the model accepts the `code_execution_20260120` tool version, he assumes the scripted lookups will work too.

They won't on that model. Calling your tools from Claude's code is programmatic tool calling on the Claude API, and Claude Haiku 4.5 does not support it, even though it accepts `code_execution_20260120` and later versions of the code execution tool. Acceptance of the tool version is therefore not proof of support.

There is a check to run before sending a request: look up the model in the Models API and read its `capabilities.code_execution.supported` value, which tells you whether the model supports programmatic tool calling. For the recipe app, `claude-haiku-5-5` is one supported model he can switch to.